**Got a server error from `client.Beta.Agents.New()`. Safe to just call it again?**

*My plan is to wrap the call in a simple loop in Go and rerun it whenever it fails.*

Look before you rerun it. When a server error occurs, or when the connection drops or times out after the request was sent, the Claude API might already have created the agent. Calling the method a second time could then give you a duplicate, so first check whether the resource exists.

The Anthropic Go SDK is cautious in the same way. Create methods with restricted retries, such as this beta one, are retried only on a 429 response or when the SDK can't connect at all. Every other error is returned to you without a retry, even if the response carries the header `x-should-retry: true`.